Finished grant applications keep getting thrown away at a wildlife nonprofit. Its drafting agent may check with a stronger model a limited number of times, and the developer's code discards any response containing the word "error".

Those drafts were complete. The agent uses the advisor tool (Messages API, beta header `advisor-tool-2026-03-01`) with `max_uses` set, which caps how many times the executor model can call the advisor model in a turn. Once the cap is reached, each additional call in that turn gets this result:

```json
{
  "type": "advisor_tool_result",
  "tool_use_id": "srvtoolu_abc123",
  "content": {
    "type": "advisor_tool_result_error",
    "error_code": "max_uses_exceeded"
  }
}
```

The executor receives the error and carries on writing without further advice, and the request itself does not fail. The developer should treat `max_uses_exceeded` as the cap working as configured, keep the executor's text, and raise `max_uses` if more guidance per turn is wanted.